A shell script drafts nightly release summaries for a game studio, and its author is pointing it at Claude on Amazon Bedrock. He is assembling the JSON by hand and is unsure where to name the model and where to state the API version.

For a raw cURL call to the `bedrock-runtime` endpoint, the model ID belongs in the URL, in the path `/model/{model-id}/invoke`. The JSON body carries `anthropic_version` set to `bedrock-2023-05-31`, along with `max_tokens` and `messages`. Here is Claude Opus 5.6 on the global endpoint, which routes dynamically to regions with capacity:

```bash
curl https://bedrock-runtime.us-west-2.amazonaws.com/model/global.anthropic.claude-opus-5-6/invoke \
  --aws-sigv4 "aws:amz:us-west-2:bedrock" \
  -u "$AWS_ACCESS_KEY_ID:$AWS_SECRET_ACCESS_KEY" \
  -H "x-amz-security-token: $AWS_SESSION_TOKEN" \
  -H "content-type: application/json" \
  -d '{
    "anthropic_version": "bedrock-2023-05-31",
    "max_tokens": 1024,
    "messages": [{"role": "user", "content": "Summarize: fixed jump bug, added desert level"}]
  }'
```

To switch to US regional routing, he changes the path to use `us.anthropic.claude-opus-5-6` and leaves the body untouched.